**One of my wallets has ETH on Ethereum and also on Arbitrum. ETH has no contract address, so how does the TRES plugin's DeBank check tell the two apart?**

For native tokens with no contract, the `tres-asset-balance-validation` skill in the TRES Finance plugin for Claude Code matches on two things together: the `asset.symbol`, compared case-insensitively, and a DeBank `chain` value that matches the TRES platform for that balance row. Your Ethereum ETH row pairs with DeBank's `eth` entry, and your Arbitrum row pairs with the `arb` entry. Symbol-only matching is the last resort. The skill uses it when a native token balance matches no specific DeBank chain entry, for example when TRES or DeBank uses a different chain label.